**A copied `data/` directory and similar leaks**

An engineer finds that a tunnel install's `data/` directory may have reached someone outside the team. That directory can hold the private key of the certificate authority (CA) or server certificate, and so can the `mcp-tunnel` Secret. If either location, or the key itself, might have leaked, a Claude Enterprise organization needs the full MCP tunnel compromise response. The same is true when a setup token and a connect token might both have leaked. That response takes the tunnel out of service and replaces it.